**Five roles a workspace member can be given through the Claude API**

Admin, billing, developer, restricted developer and user are the roles available when changing a User's role in a Workspace through the Claude API. In a request they are written `"workspace_admin"`, `"workspace_billing"`, `"workspace_developer"`, `"workspace_restricted_developer"` and `"workspace_user"`. The chosen string is sent as the `workspace_role` body parameter of Update Workspace Member, an organization endpoint in beta.

```json
{
  "workspace_role": "workspace_restricted_developer"
}
```